Two members of a data team compared results on their CSV analysis Agent Skill. Nadia's version ignored "my boss wants a chart from this data file." Ravi's version jumped in on a request to upload CSV rows to a postgres database. The symptoms point to opposite fixes in the skill's `description`.

When should-trigger queries fail, as with Nadia's, the description may be too narrow. She should broaden its scope or add context about when the skill is useful.

When should-not-trigger queries set the skill off, as with Ravi's, the description may be too broad. He should add specificity about what the skill does not do, or clarify the boundary between it and adjacent capabilities, here separating data analysis from loading rows into a database.